Take a conversation with 100,000 cached tokens that gets refused and moves to a Claude model whose input price is $5 USD per million tokens. Recaching it there comes to $0.625 USD. If the retry carries the token from the refusal, the same content comes to $0.05 USD. Another model may have a different cache read price, so the amounts hold for this example alone. The token responsible for the lower charge belongs to fallback credit, a Messages API beta.